An intermittent failure puzzles a hobbyist who has Claude enter census records into a desktop family-tree program. Some turns pass, others end with `invalid_request_error`. The script finds the first requested action in each reply, performs it, and reports on that one alone.

The cause lies in batch actions of the computer use toolset (`computer_toolset_20260801`). Claude Opus 5.6 can return several `tool_use` blocks in one response, and the Messages API rejects a request that leaves any of them unanswered. A loop reading only the first block therefore fails on its next call whenever a batch arrives. Go through every `tool_use` block in order and send one `tool_result` for each, matched by `tool_use_id` and carrying `"toolset_name": "computer"`, in the next `user` message. Actions skipped after a failure count too: they are answered with `is_error: true`.